An IT analyst has been asked to build a nightly report of repair tickets and needs to know which columns are mandatory. The maintenance export specification in Anthropic's Claude for Manufacturing plugin requires six:

- `work_order_id`: the CMMS's (maintenance system's) own ID, unchanged
- `asset_id`: the same ID the MES (production system) downtime export uses, or both columns if the systems differ
- `asset_name`: the plant's name for the machine
- `type`: `corrective` / `preventive` / `inspection`, mapped from the CMMS's own types and never blank
- `status`: `open` / `in_progress` / `closed`
- `opened_at`: a timestamp

`closed_at` is required once a work order is closed. Five fields are optional: `failure_mode`, `close_out_note` (verbatim free text, which the `breakdown-diagnosis` skill mines), `parts_used` (`part_no:qty;…`), `labor_hours` (decimal hours) and `pm_plan_id`.